**Read-only key for eDiscovery, so low risk?**

*Hi all, our eDiscovery tool fetches chats and files from Claude Enterprise through the Compliance API and never removes anything. Which scope do I pick, and can I relax about a key that only reads?*

Create a Compliance Access Key with `read:compliance_user_data` and leave `delete:compliance_user_data` unselected, because a tool that never deletes has no use for it.

Don't relax, though. With the read scope alone, the key can open every chat, file, project, and session transcript in each organization it covers, including content the primary owner has never seen. Handle it the way you would a production database credential: keep it in a secrets manager, and never put it in source control or SIEM forwarder configuration.